After Tomás added a pick-list for deployment regions to his Claude Code plugin, it stopped loading. He had marked the field `multiple` so people could choose several regions, and he had given it no default.

Both choices break the rules for `options`, the key that limits a `userConfig` field (a value Claude Code prompts for when the plugin is enabled) to a fixed list. The key works only on a `string` field that is neither `multiple` nor `sensitive`. Every option must be a plain label between 1 and 64 characters long. The field also needs either a `default` equal to one of the listed values or `required: true`, which forces the user to choose.

A plugin that breaks these rules fails to load. Tomás removes `multiple`, sets `required: true`, and runs `claude plugin validate` in his shell, which reports anything else it rejects. His users need Claude Code v2.1.271 or later.